An eighth-grade teacher is tired of worksheets on which all the problems are the same type with the numbers swapped. He asks what keeps a generated practice set from looking like that.

The math reference of Anthropic's `k12-lesson-plan-creation` skill makes structural variety required, not optional. Before writing the practice problems (`shared.p1`..`pN`), Claude is told to enumerate the standard's structural cases. The list runs the full span from the baseline case, the one every student must clear, to the structurally hardest case, the one students most often get wrong, such as the missing-leg case for the Pythagorean theorem.

Claude then writes the set so that every enumerated case is a numbered, required problem or the exit ticket. Each case is named in that problem's `teacher` facet, which shows what the problem is there to cover.